**Troubleshooting an eval hill-climbing report**

These entries cover the Claude API hill-climbing workflow, in which an app is improved round by round against a fixed eval and the results are reviewed in a report.

**A docx or pptx output shows only a download chip.**
The full report viewer is working as intended. It previews `image` and `svg` attachments inline, `html` inside a sandboxed iframe that scrolls, `pdf` through the browser's own viewer, and `json` or `text` in a `<pre>`, all with Hide/Show toggles. Other formats use kind `file` and are offered for download.

**The flow needs a preview that the viewer lacks.**
Add it in `ArtifactView`, located in `report/frontend/atoms.jsx`, and run `frontend/scripts/build.sh` to rebuild. If the path is missing from your extracted copy of the claude-api skill, that is expected, because the frontend sources are not extracted with it.

**Scores climb on the cases read each round, and it is unclear whether the app improved.**
The analyzer, which reads transcripts and suggests changes, fixes the specific cases it is shown by design. A gain on those cases cannot serve as the result. Report the score from cases it has never read.

**The team is unsure how elaborate the split should be.**
Start from the number of cases. Use the simplest arrangement that still produces a reliable held-out score. By default that is a train set the analyzer reads and a test set it never opens, drawn at random and stratified by `tags[0]`, the case's primary grouping key, never by baseline score.